**The purpose of `request_id`**

`request_id` lets Anthropic trace a request end-to-end. It appears in the body of error responses from Claude Managed Agents (beta) endpoints, next to `type` and `error`, and its value starts with `req_`:

```json
{
  "type": "error",
  "error": { "type": "api_error", "message": "..." },
  "request_id": "req_011CRv1W3XQ8XpFikNYG7RnE"
}
```

A developer who reports an issue to Anthropic should include this value in the report.